Self-hosted sandboxes for Claude Managed Agents, which run an agent's tool calls on infrastructure you control, are in beta on every model. Three platforms offer the feature, each with beta status: the Claude API, Claude Platform on AWS, and Claude Models on Google Cloud (Anthropic managed). On the Google Cloud platform, you write your own worker process.